**Can I treat every `prefix_diff.py` flag on a mixed-model Claude conversation as a bug ticket?**

No. The script compares pairs of Claude API requests for changes that break preserved thinking, but it generally doesn't know which models read each other's thinking blocks. Three flags can appear without a real problem:

- the first switch between models;
- a return that replays new blocks from the other model;
- a switch pair where `role: "system"` messages were left out for a model that doesn't accept them.

The first two can be flagged even where the API accepts the request, so confirm them with the preserved-thinking probe before filing anything. The third is not a finding when those omitted messages are the only difference between the two requests.